A finance director needs to know where a piece of her company's legal work stands and what a contract signed last quarter says about a particular term. Her company is a client of Carta Law, and she would like to ask both questions in plain language.

The Carta integration on the Claude marketplace allows this. According to its listing, Carta Law clients can ask about their legal work and get answers from two places. One is live matter data, a matter being a piece of legal work handled for a client. The other is information extracted from executed documents, meaning documents that have been signed. Her status question draws on the first, and her contract question on the second. The listing ties this capability to Carta Law clients specifically, and she adds the integration with its "Add to Claude" button.